**`"access_type": "passthrough"` on a user profile**

`access_type` is a field on a user profile, the record that stands for a customer in Claude Platform's Linked billing beta. If Anthropic has limited your organization to billing customers, send this value with the name and `reference_id` when you create the profile:

```json
"access_type": "passthrough"
```

Without it, such an organization can't bill the profile. For a profile that already exists, update its `access_type` instead of creating another.